**Q: We turned on the option that keeps Claude Code from writing outside the project. Now it can't edit its own settings either. Bug?**

That behavior belongs to the setting. `permissions.blockWritesOutsideWorkingDirectories` blocks writes outside the session's working directories, and while it is on, writes to Claude Code settings files are blocked as well. The settings case produces this message:

```
Writes to Claude Code settings files are blocked while permissions.blockWritesOutsideWorkingDirectories is on
```

A write to a path outside the working directories produces one of these:

```
<path> is outside <dirs>; the permissions.blockWritesOutsideWorkingDirectories setting blocks writes outside the working directories
<path>: Writes outside the working directories are blocked (permissions.blockWritesOutsideWorkingDirectories)
```

All three messages name the setting, which makes the cause easy to recognize.